Ingrid works on a Linux desktop and pastes with the middle mouse button out of long habit. She runs Claude Code in fullscreen mode and wants text that she copies there to be ready for a middle click in another window as well as for an ordinary paste.

Claude Code 2.1.161 (June 2, 2026) changed the fullscreen mode clipboard to support this. On Linux it began using `wl-copy`, `xclip` or `xsel` when available. It also began copying to both the clipboard and the PRIMARY selection, which is the one that middle-click paste uses.

Ingrid checks that one of those three utilities is available on her machine and that she runs 2.1.161 or later. After she copies in fullscreen mode, she can paste from the clipboard or with the middle button.